# Briefing: Tool, Call and Search Problems on Zoom MCP

**Subject.** This briefing covers the zoom-mcp RUNBOOK, found at `partner-built/zoom-plugin/skills/zoom-mcp` in Anthropic's knowledge-work-plugins GitHub repository as part of the partner-built Zoom plugin for Claude. Its title calls it a "5-Minute Preflight", and it is intended for use before working with the Zoom MCP server. The checklist covers token export, tool discovery, OAuth scopes on the token, and whether AI Companion features are enabled.

**A tool cannot be found.** The error `-32602 Can not found tool: ... in this MCP Server` has two likely causes, which are the wrong endpoint surface and the wrong tool name. The runbook advises running `tools/list` again and taking the current names from the active MCP server. Knowing which server offers which tool helps here: `create_file_with_content` and `get_file_content` are the tools that a client should see on the dedicated Zoom Docs MCP server.

**A call fails in handling.** When the response is `-32603 Call handle error`, the runbook points to missing required parameters or a server-side call handling failure. The recommended action is to re-check the required arguments against the live schema and then retry the call.

**A search yields no useful meeting content.** This symptom has no error code in the runbook. Its likely causes are AI Companion features that are missing or data that has not been indexed. Three remedies are listed: turn on Smart Recording and Meeting Summary, widen the search window, or use `recordings_list` as a fallback.